A project entity in the Canopy build plan (archived repository anthropics/riv2025-long-horizon-coding-agent-demo) has a uuid `id` and a unique uppercase `key` of at most 10 characters, such as "CAN" or "PROJ". Its `name` is required and limited to 100 characters, and its markdown `description` is optional. `leadUserId` names the project lead, the optional `defaultAssigneeId` auto-assigns new issues, and `issueCounter` generates issue keys like CAN-123. The remaining fields are `createdAt`, `updatedAt`, a hex `color`, an `icon` (emoji or icon name), an `isArchived` boolean and a `settings` object for workflow customization and permissions.